**How do I control what Claude can touch in my SuperBooks account? I'd rather not hand over everything at once.**

Access is granted scope by scope. According to the SuperBooks listing in the Claude marketplace, every connection to the SuperBooks connector goes through OAuth, an authorization sign-in, with per-scope consent. A scope is one area of permission that you agree to when connecting. SuperBooks says that a tool whose scope you did not grant is never offered, so Claude is not presented with it at all. The tools available in a conversation therefore depend on the scopes you consented to.